**Q: I confirmed my phone number when I checked out for Claude Ultra, but I still seem to have a temporary limit. Didn't that verify me? What do I submit?**

Phone verification at checkout is a separate step, and it doesn't remove the temporary limit. A "verified" Ultra account means something different. To help prevent fraud and abuse, Anthropic automatically verifies Claude Ultra accounts using factors like your account and payment history. Until that happens, the temporary limit applies. There is nothing for you to submit or do: Anthropic removes the temporary limit automatically once your account is verified. From then on, your Ultra account has no five-hour limit, while the plan's weekly limits still apply.